`claude-opus-5-6` and `claude-sonnet-5-6`, the IDs of Claude Opus 5.6 and Claude Sonnet 5.6, both support streaming thinking summaries on the Claude API, but their summaries come late. The summary, requested with `display` set to `"summarized"`, is sent once the reasoning has ended. A loop that prints `thinking_delta` events, which carry the summary, has a pause first and prints the summary only afterward. Thinking titles can show status during that wait.